An airline-crew rostering team wants its code generator, a Go tool published at `go.example.com`, ready the moment the agent begins. The obvious move is to add it to the preinstall list beside `goimports`.

Order of events rules that out in a Claude Managed Agents (beta) cloud environment with `limited` networking. A module from a host outside Anthropic's well-known public list needs `GOPRIVATE`, or `GONOSUMDB` if the version is cached. Entries in `packages` install before the agent can set either one. Keep well-known modules in `packages` and allow the other host, as in this Python SDK call:

```python
environment = client.beta.environments.create(
    name="crew-rostering",
    config={
        "type": "cloud",
        "packages": {"go": ["golang.org/x/tools/cmd/goimports@latest"]},
        "networking": {
            "type": "limited",
            "allowed_hosts": ["go.example.com"],
            "allow_package_managers": True,
        },
    },
)
```

During each session, the agent runs `go env -w GOPRIVATE=go.example.com` and then installs the generator. Both settings skip verification against `sum.golang.org`, so they are for trusted hosts only.